**Q: Does LetsFG compare flights on the ticket fare alone?**

It goes further than the fare. The LetsFG plugin for Claude prices the whole trip, and its marketplace listing names the extras it counts: bags, airport transfers and Uber into the city. The stated purpose is that "a cheap flight to the wrong airport does not fool you." A low fare that lands at an inconvenient airport can stop looking like a bargain once luggage and the ride into town are added, and LetsFG puts those costs into the comparison. This follows the plugin's premise that the cheapest ticket is not always the cheapest trip.